Doppel's analysts no longer spend their time moving alerts through queues, according to Anthropic's case study of the social engineering defense company. Automation frees them for work that needs human judgment. They label the hard cases that become evals, the test sets used to grade Doppel's models. They also run investigations and red-team exercises and write threat intelligence reports for customers.